Mei's server answers every rejected subscription with one generic failure, so client authors cannot tell a typo from a missing feature. The MCP Events extension (SEP-3415, created 2026-10-05, status Final) separates the two.

`InvalidParams` (`-32602`), the standard JSON-RPC code, is for a statically invalid request: arguments that do not match the event's `inputSchema`, a callback `delivery.url` that is malformed or not `https`, or a `delivery.secret` that is not a valid `whsec_` value.

`Unsupported` (`-32026`) is for a well-formed request that asks for a capability or option not supported here. Its `data` identifies what was asked for, such as push delivery on an event type that does not offer it:

```json
{ "feature": "deliveryMode", "value": "push" }
```

The number `-32026` was provisional until the SEP's acceptance; the current MCP specification holds the authoritative value.